Nimbus Land, an app hosting plugin in the Claude marketplace, includes tools for inspecting apps, builds, configuration and databases. For apps there are `get_app`, `list_apps`, `get_app_health` and `get_app_logs`. Builds are covered by `get_build`, `get_build_logs` and `list_builds`. The group also contains `get_env` and `list_databases`, making nine tools in all.